**Lookup Guide: Finding a HubSpot Tool in Claude by Subject**

The HubSpot integration for Claude, published in the Claude marketplace, lists its tools by name. This guide covers the ones outside the core CRM record group, sorted by the subject in each name.

**If the subject is how HubSpot data is laid out,** look at the schema and property tools. The lookup names are `discover_hubspot_schema`, `get_properties` and `search_properties`. The management names are `manage_custom_properties`, `manage_custom_pipelines` and `manage_custom_object_types`.

**If it is a segment,** meaning a defined group of records, there are two tools: `manage_segment` and `query_segments`.

**If it is messages and exchanges,** the options are `search_communications`, `search_conversations` and `get_conversation_channel_metadata`. None of these three names begins with `manage_`.

**If it is social media,** four tools apply. Channels appear in `get_social_channels`, and posts appear in `read_social_posts`, `manage_social_posts` and `get_social_post_analytics`.

**If it is marketing email,** the pair is `manage_marketing_email` and `get_marketing_email_analytics`.

**If it is a web page,** the page type decides, since `manage_website_page` and `manage_landing_page` are separate tools.

Two words recur across groups and are easy to confuse. "Channel" occurs in both `get_social_channels`, a social media tool, and `get_conversation_channel_metadata`, a communication tool. "Analytics" occurs in two names, one for social posts and one for marketing email, and both start with `get_`.